**Q: So I ran all my test questions through Claude and now I have a pile of answers. How do I turn that into something measurable?**

Feed each question-answer pair into a grader. A grader objectively measures the quality of Claude's response by assigning it a score, typically from 1 to 10. This is step 4 of the prompt evaluation workflow in the Claude Academy course "Claude with Google Cloud's Vertex AI". In the course's example, three pairs go into the grader and receive scores of 10, 4 and 9. Once every response has a score, you average them to get a single measurement of how the prompt performed. Implementing an effective grader does involve some complexity.